**Is "use subagents sparingly" enough for the tool description, or does Claude Fable 5.2 need more than that?**

A description meant to rein in delegation by Claude Fable 5.2 should do three jobs:

- State what a subagent adds to the cost of a session.
- Say when delegation is worth it and when it isn't.
- Tell the model how to brief a subagent that it starts.

Fit the text to your own requirements, and adjust the cases in which it tells the model to delegate. Write one only if Claude Fable 5.2 is starting more subagents than your tasks need. Because it changes `tools`, ship it in new conversations: a stored conversation resumed after that change can get a 400 error.